On her laptop, a computer science student named Lucía is making her first assistant that looks up her GitHub repositories. She assumes she must rent a host and open a network connection before her program can talk to the helper program that provides the GitHub tools. With the Model Context Protocol (MCP), she can keep everything on one computer. The helper is an MCP server, and the part of her program that talks to it is the MCP client. The most common MCP setup runs both on the same machine, where they communicate through standard input/output. Lucía can run the GitHub MCP server locally and let her client exchange messages with it in both directions that way. Standard input/output is not the only option, since MCP also works over HTTP, WebSockets and other network protocols.